`skill.md`, in the `managed-agents/slack` directory of anthropics/claude-quickstarts, is the setup guide for the Slack × Claude Managed Agents bridge. It contains the ordered checklist, a debugging table and the known gotchas: scope vs event-subscription, `xoxb` vs `xapp`, workspace-scoped webhooks, and retrieve-then-filter. The quickstart's CLAUDE.md, which holds Claude's project instructions, directs Claude to read `./skill.md` and take the user through it step by step.